**I fetch every run of my deployment and throw away the successful ones in my own code. Can the API do that filtering?**

It can, with the `has_error` filter on the Claude Managed Agents (beta) deployment run listing. Setting it to true returns only the trigger attempts that failed. In Python:

```python
for run in client.beta.deployment_runs.list(deployment_id=deployment.id, has_error=True):
    print(run.created_at, run.error.type, run.error.message)
```

The TypeScript SDK names the resource `deploymentRuns`, and you iterate it with `for await`:

```typescript
for await (const run of client.beta.deploymentRuns.list({
  deployment_id: deployment.id,
  has_error: true,
})) {
  console.log(run.created_at, run.error?.type, run.error?.message);
}
```

Over raw HTTP, call `GET /v1/deployment_runs?deployment_id=...&has_error=true` and send the `managed-agents-2026-04-01` beta header yourself, since only the SDK sets it automatically.